When an artifact that was created in a Claude chat becomes publicly viewable, the Compliance API logs the publish that caused it. An administrator looking for that moment can query GET `/v1/compliance/activities` and filter `activity_types[]` to the type that records a newly published artifact version, `claude_artifact_published`. The link to public visibility holds for chat-created artifacts; for artifacts made outside a chat, the type also covers saves of private artifacts.